**Calculating one developer's Edit acceptance rate from two records**

Suppose a team lead wants to know what share of Claude Code's Edit proposals one engineer accepted on 2025-09-08. The Claude Code Analytics API, an Admin API endpoint at `/v1/organizations/usage_report/claude_code`, returns two records for her. Only the relevant fields are shown, and the counts are illustrative.

```json
[
  {
    "actor": {"type": "user_actor", "email_address": "developer@example.com"},
    "terminal_type": "iTerm.app",
    "is_remote": false,
    "tool_actions": {"edit_tool": {"accepted": 36, "rejected": 4}}
  },
  {
    "actor": {"type": "user_actor", "email_address": "developer@example.com"},
    "terminal_type": "tmux",
    "is_remote": true,
    "tool_actions": {"edit_tool": {"accepted": 5, "rejected": 5}}
  }
]
```

**Match the actor.** `actor` is the user or API key behind the activity. Both records have type `user_actor` and the same `email_address`, so they belong to one person. Had she authenticated with an API key, the type would be `api_actor` and the identifier `api_key_name`.

**See why there are two.** A record covers a single combination of dimension values. The first describes local sessions (`is_remote` is `false`) in `iTerm.app`. The second describes remote sessions (`is_remote` is `true`) in `tmux`.

**Add the counts, then divide.** Her daily totals are the sum of her records: 36 + 5 = 41 accepted and 4 + 5 = 9 rejected. The rate is 41 / 50, or 82%.

Two shortcuts give wrong answers. Reading only the first record yields 90%. Averaging the per-record rates of 90% and 50% yields 70%, which overweights the smaller record.

The same arithmetic works for the other keys in `tool_actions`, which are `multi_edit_tool` (MultiEdit), `write_tool` (Write) and `notebook_edit_tool` (NotebookEdit). Each reports how many proposals the user `accepted` and `rejected`.